**Questions and answers on maintaining a tracker with the deal-tracker skill**

**What is deal-tracker?** It is a skill in the investment-banking plugin of Anthropic's GitHub repository anthropics/financial-services. It keeps milestones, deadlines, action items and status updates for multiple live deals, maintains a pipeline view of them, and surfaces deadlines that are approaching and items that are overdue.

**How is the work organized?** The workflow runs through Deal Setup, Milestone Tracking, Action Items, Weekly Deal Review and Output, five steps in that order.

**How often does the tracker need updating?** Weekly is the minimum. The skill's reasoning is that a stale tracker is worse than having none.

**What happens when a deal's milestones start to slip?** The skill says to flag the deal, on the grounds that early warning prevents surprises. The pipeline summary in the weekly review also has a line for deals at risk, giving missed milestones and stalled processes as the signs.

**What else does that pipeline summary report?** It counts total active deals by stage, notes new mandates or pitches in the pipeline, and lists the closings expected this quarter.

**Can the pipeline view help with forecasting?** The skill says the view should show each deal's stage, size and likelihood, and it describes this as useful for revenue forecasting.

**Should buyer or investor comments be recorded?** Yes. Notes on such feedback are kept because patterns in it inform adjustments to strategy.

**Where do finished deals go?** Closed and dead deals are archived separately, which keeps the active view clean.